`allowed_hosts` is a setting on an entry used by a Claude Tag self-hosted Agent Proxy, the proxy that adds credentials for Slack sessions running inside your network. A secret from the proxy's secrets file, or a Google Cloud ID token the proxy creates, isn't sent to Anthropic unless `allowed_hosts` includes an Anthropic host or a response gives the value to the session. The response route is real: a service can repeat the value, and a call using the proxy's cloud identity can return it. What the session reads can reach Anthropic, such as in its transcript.